# Choosing syntax by warehouse: four everyday tasks

This guide starts from the warehouse and gives its form for four tasks: stepping a date back one day, leaving a column out of `SELECT *`, flattening an array column, and matching a regular expression. The forms are those of the SQL dialect reference in the data-context-extractor skill, from the data plugin in Anthropic's knowledge-work-plugins repository. Simple string matching needs no choice, since `LIKE` is available in all five dialects.

**If the warehouse is BigQuery,** write `DATE_SUB(date_col, INTERVAL 1 DAY)` for the previous day and `SELECT * EXCEPT(column_to_exclude)` to drop a column. Flatten with `UNNEST(array_column)` and match with `REGEXP_CONTAINS(col, r'pattern')`.

**On Snowflake,** the keyword for dropping a column is EXCLUDE: `SELECT * EXCLUDE (column_to_exclude)`. A day is subtracted with `DATEADD(DAY, -1, date_col)`. `FLATTEN(array_column)` opens an array, whose elements are accessed with `value`, and `REGEXP_LIKE(col, 'pattern')` handles regex.

**With PostgreSQL or Redshift,** list every wanted column, because EXCEPT is not available for column selection. Use `date_col - INTERVAL '1 day'` and `col ~ 'pattern'`. `UNNEST(array_column)` applies to PostgreSQL, while arrays are limited in Redshift.

**For Databricks/Spark SQL,** pass a plain number in `DATE_SUB(date_col, 1)`, flatten with `EXPLODE(array_column)` and use `RLIKE` for regex. `SELECT * EXCEPT (column_to_exclude)` is marked as Databricks SQL.

**In MySQL,** the date expression matches BigQuery's, `DATE_SUB(date_col, INTERVAL 1 DAY)`, and the regex keyword is `REGEXP`. Columns must be listed explicitly, as there is no EXCEPT. Native array support is limited, and arrays are often kept as JSON.